**Workspace endpoints in the Claude API beta**

The workspace endpoints in the Claude API beta reference cover five operations: List Workspaces, Create Workspace, Get Workspace, Update Workspace and Archive Workspace. Listing and creating share the collection path, using `GET` and `POST` respectively. Retrieving and updating share the path that ends in `{workspace_id}`. Archiving is a `POST` to an `/archive` path under the workspace.

```
GET  /v1/organizations/workspaces
POST /v1/organizations/workspaces
GET  /v1/organizations/workspaces/{workspace_id}
POST /v1/organizations/workspaces/{workspace_id}
POST /v1/organizations/workspaces/{workspace_id}/archive
```